Model choice on the Claude API has no effect on whether a tool loop pays for reasoning from earlier in the current turn. Claude Fable 5.2, Claude Opus 5.5, Claude Sonnet 5 and Claude Haiku 5.5 all follow the rule that applies to every model: thinking from previous requests of the assistant turn remains in the context and is billed as input. A turn here is the full tool loop, however many requests it takes.